`httpx2.alias_httpx()` makes `import httpx` resolve to `httpx2` for the whole Python process. It matters for the Anthropic Python SDK, which sends requests with `httpx2`, a fork of `httpx`. By default, tools that patch `httpx` itself don't see those requests: OpenTelemetry's `HTTPXClientInstrumentor`, Sentry's `httpx` integration, `respx` and `pytest-httpx` are examples. Call the function once at startup, before anything imports `httpx`.

```python
import httpx2

httpx2.alias_httpx()
```